**Does the connect token go into an environment variable for the tunnel client? That's how I'd normally pass a secret in Docker Compose. This is for a Claude Enterprise MCP tunnel.**

In the reference Compose file it arrives as a file. The `tunnel-client` service mounts `./data/connect-token` read-only at `/etc/tunnel-client/connect-token`, and it mounts `./config/tunnel-client.yaml` read-only as well. The value that comes in through the environment is `TUNNEL_ID`.

```yaml
    image: ${TUNNEL_CLIENT_IMAGE:?}
    command: ["connect", "--config=/etc/tunnel-client/config.yaml"]
    environment:
      TUNNEL_ID: ${TUNNEL_ID:?}
    volumes:
      - {type: bind, source: ./config/tunnel-client.yaml, target: /etc/tunnel-client/config.yaml, read_only: true, bind: {create_host_path: false}}
      - {type: bind, source: ./data/connect-token, target: /etc/tunnel-client/connect-token, read_only: true, bind: {create_host_path: false}}
```

The service runs `TUNNEL_CLIENT_IMAGE`, set in `.env`, with the `connect` command and the path of the mounted config.